Halfway through migrating a shop's product catalog, a freelance developer finds that Claude Code can no longer authenticate. She had signed in through `CLAUDE_CODE_OAUTH_TOKEN`, the environment variable that holds an OAuth access token for claude.ai authentication, and that token has expired. She wonders whether the open session will pick up a fresh one.

Claude Code uses the token she set for the whole session, unless she runs `/login`. Replacing an expired token therefore takes two steps: generate a new one with `claude setup-token`, then restart Claude Code with the new value.

```bash
claude setup-token
export CLAUDE_CODE_OAUTH_TOKEN="new-access-token"
claude
```

She sets the value in her shell because Claude Code ignores this variable in project and local settings.